The `/build-zoom-bot` skill, part of the partner-built Zoom plugin for Claude, ends its list of three common mistakes with "Forgetting post-meeting storage and retry behavior." The warning names two things that Zoom bot projects can overlook: storage after the meeting, and retry behavior. Storage also appears in the skill's scope, in the area called storage, post-processing, and event flow design.